A marina's berth-allocation helper is pinned to a Claude model older than 4.6, and the harbour office wants it to work through boat lengths and arrival dates before proposing a layout. The C# developer has to tell the model how much room it gets for that reasoning.

On Claude models before 4.6, thinking is enabled with a fixed token budget. In the Anthropic C# SDK that is `ThinkingConfigEnabled`, assigned to `Thinking` on `MessageCreateParams`:

```csharp
MaxTokens = 16000,
Thinking = new ThinkingConfigEnabled { BudgetTokens = 4096 },
```

Two limits bound `BudgetTokens`. It must be at least 1024, and it must be less than `MaxTokens`; 4096 against 16000 satisfies both. This form belongs to older models. It is deprecated on Opus 4.6 and Sonnet 4.6, and it returns a 400 on Opus 4.7+, Sonnet 5+, and Fable and Mythos 5/5.1/5.2.